A scheduled deployment in Claude Managed Agents (beta) starts sessions on a schedule. On Claude Models on Google Cloud (Anthropic managed), revoking Google Cloud access does not stop such a deployment. Pause the deployment to prevent new scheduled runs, keeping in mind that manual runs remain allowed, or archive it to end the schedule permanently. In both cases, sessions that are already running continue.